**Claude Tag for marketing teams**

"Claude Tag for marketing teams" covers four jobs that Claude does in Slack: answering policy questions from team docs, drafting from campaign threads, checking lead state and posting a weekly metrics digest. The connections it needs (tools that an admin links for the channel) vary by recipe. They are HubSpot or Salesforce, plus Google Drive, Notion or Confluence, with BigQuery or Snowflake for the metrics digest.